Priya runs a small customer-support agent through Amazon Bedrock, and the agent has been saving notes to a memory store for weeks. She wants to see what has piled up there before she decides what to tidy. Guessing note names one by one is getting her nowhere.

The Claude API beta for Amazon Bedrock has an endpoint for this, List Memories. It reads the contents of a single memory store and hands them back one page at a time:

```
GET /anthropic/v1/memory_stores/{memory_store_id}/memories
```

Priya puts her store's ID in the path and sends a GET request. The response carries a `data` array with one page of items and a `next_page` value for fetching more. With no query parameters, the call covers the whole store, 20 items per page.